**The precondition on a non-null `budget`**

`budget`, written `Budget` in C# and Go, can carry a non-null value in a Claude Managed Agents (beta) session update only if the session has a budget at the time of the request. Two cases fail that test. A session created without a budget can't gain one through an update, and a session whose budget was removed with `"budget": null` can't have one re-added.